**Decision guide: should you take "Building Effective Human Agent Teams (Beta)" on Claude Academy?**

Four questions help settle whether this Claude Academy course fits you.

**1. How does your organization use AI today?** The course is written for people whose organizations already use AI in single-player mode. In the course's terms, single-player mode means asking AI to help complete tasks and treating it as a trusty assistant, which is how most people work with it. If that describes your workplace, you match the starting point.

**2. Where do you want to go next?** The intended learner wants to make the jump to multiplayer AI, a shift that the course likens to building a human-agent team. Its subject is the benefits of that move and how to prepare a team for it.

**3. What is your role?** Team leads and innovators are the named audience. You do not need a technical background, so a lead who has never written code is not excluded.

**4. Can you spare 45 minutes?** That is the listed length. The time covers a course of 5 lessons, and the course also lists 1 quiz and a completion badge. It carries a Beta label.

| Your situation | Match with the stated audience |
|---|---|
| Nontechnical team lead, organization uses AI as an assistant, wants multiplayer AI | Yes |
| Innovator pushing an organization beyond single-player use | Yes |
| Organization does not yet use AI | No, the audience already uses single-player AI |